A marketing director complains that her campaign materials in Claude keep turning up in new places, and she insists she did not rearrange them. The workspace administrator would like a weekly list of reshuffles done by somebody other than the person who owns the folder.

The Compliance API supplies this without any ownership lookup. Each `claude_artifact_folder_moved` activity from `GET /v1/compliance/activities` has a `moved_by_owner` field. It is true when the person who moved the folder was its owner and false when it was someone else.

```python
moved_by_others = [
    a for a in activities
    if a.get("type") == "claude_artifact_folder_moved"
    and a.get("moved_by_owner") is False
]
```

`activities` holds the records gathered from the response's `data`. The field is optional and nullable, so the explicit `is False` test avoids counting empty values. For each match, `actor` shows who made the move and `claude_artifact_folder_id` identifies the folder.